The solo founder of a podcast-transcript search tool does two kinds of work from one terminal: testing prompts all day and, occasionally, administering her organization. She would prefer that her prompt experiments not run with admin power.

The `ant` CLI for the Claude API handles this with profiles, which are named logins. A profile's OAuth scope set, its list of permissions, rides on every token that the profile mints, so a profile holding `org:admin` puts that privilege on all its requests. She keeps privileged work on a dedicated profile such as `admin`, runs daily inference on an unprivileged one such as `default`, and picks between them with `--profile` or `ANTHROPIC_PROFILE`:

```sh
ant --profile default models list
ANTHROPIC_PROFILE=default ant models list
ant auth status
```

The first two lines choose the profile for a single command. The third shows what the active token carries.